Adding a second Helm install to an existing Claude Enterprise MCP tunnel means copying three things unchanged: the tunnel ID, the domain, and the routes. It also means counting tunnel clients, because all installs combined may run three at most. Two installs on the default of 2 would exceed that limit. The value to add to the new install's `values.yaml` to stay within it is `gateway.replicaCount`.